Returning to university at forty, Karim retypes the same explanation at the start of every AI chat: who he is, what he studies, and please don't just do it for him. He has finished Lesson 1 of Claude Academy's AI Fluency for Students course and wants a lasting setup.

The course's exercise for configuring an AI learning partner takes about 15-30 minutes and works with Claude or another preferred assistant. Karim starts a new conversation or continues the one from Lesson 1. If starting fresh, he shares his learning context document from Lesson 1. He shares the video transcripts from lessons 1 and 2 so the AI understands AI Fluency and his approach. He explains that he wants a study buddy for ongoing use, and he specifies that he wants help learning, not completing assignments.